The Continue with Claude page is an optional step in connector sign-up with Claude, which is in beta. Your authorization server can show it when Claude's authorization request carries `idp_hint=claude`, the parameter that asks you to sign the person in with Claude. The page has one button, labeled with any of the allowed phrases. It should state your product's name, since the visitor might have come from a plugin (a bundle of connectors and tools) that someone else published. Without this page, you redirect the person straight to Claude's approval page.